30-day data retention is a requirement of some Claude models, and an organization's legacy zero data retention (Legacy ZDR) arrangement may not cover those models. In that case the Claude API rejects the call. Sending the request from a workspace that has 30-day retention enabled makes the model usable. The setting is not limited to that one model: it applies to the workspace's requests to every model.